A research sales lead needs something brief for the morning call and a full document to circulate once it has been approved. The final step of the earnings command in the equity-research plugin of Anthropic's anthropics/financial-services repository, called Deliver Output, tells Claude to provide both. The first deliverable is a DOCX report, an earnings update of 8-12 pages. The second is a summary that highlights three things: the beat or miss on key metrics, any guidance changes, and the thesis impact, expressed as positive, negative or neutral. The sales lead can read the summary to learn how the quarter compared with expectations and which way it moves the investment thesis, and turn to the DOCX file for the detail.